To launch the same workflow again and again from Claude Code agent view without rewriting its prompt, package the task as a skill. Agent view hands a skill to a fresh background session as the opening prompt, and it treats your own commands and built-ins that expand into prompts, like `/init`, the same way. Some built-in commands do not run from this research-preview screen; your text remains in the input, and the command has to be entered inside a session after you attach to it. The sign of that case is the hint `isn't available in agent view`.